A market analyst mapping developer tools notices plenty for executives and plenty for coders, and asks who serves the people in between. Jake Brereton, COO at LaunchNotes, made the same observation in Anthropic's case study. "Most engineering tools today target either VPs and CTOs with analytics dashboards or individual contributors with coding assistance," he said. In his view, the middle management layer, which keeps engineering teams aligned and productive, has been overlooked. He named it as the company's direction: "That's where we're heading, with Claude in Amazon Bedrock as our backbone." The related product is Graph, the LaunchNotes developer productivity solution that combines GitHub, Jira, and Linear data with Claude's analysis.